A project-management copilot on Claude Fable 5.1 loses Claude's reasoning partway through long sessions, and its developer plans to pay for replays of every logged conversation to find out why.

With preserved thinking, which Claude Fable 5.1 has, editing an earlier turn invalidates every `thinking` block after it. Three sources reveal such edits, listed in order of evidence:

1. The Claude API's own diagnosis, obtained by replaying conversations with the probe script `drop_block_probe.py`, which sends the `thinking-binding-controls-2026-08-01` beta.
2. The diff of consecutive request bodies.
3. The harness code that builds the requests.

The diff and the code read come first in time, since they show where to look before money goes to replays. They matter again afterwards: once the API has named the shape of a break, they localize it to a line of code.